**Where Managed Agents lives in the Anthropic Rust SDK**

Managed Agents is a beta part of Claude Platform in which an application creates agents and the environments they run in. The Anthropic Rust SDK exposes it under `client.beta()`. Agents are handled by `client.beta().agents()`, environments by `client.beta().environments()`, and vaults by `client.beta().vaults()`. Each of these methods attaches the beta header that it needs, so Rust code never sets that header by hand.

Types follow the same layout as the methods. Each resource has a module under `anthropic::types::beta`, and the request and configuration types for that resource are found there:

| Methods | Types |
|---|---|
| `client.beta().agents()` | `anthropic::types::beta::agents` |
| `client.beta().environments()` | `anthropic::types::beta::environments` |
| `client.beta().vaults()` | `anthropic::types::beta::vaults` |

A developer looking for `AgentCreateParams` therefore imports it from the `agents` module, and one looking for `EnvironmentCreateParams` imports it from the `environments` module.

The crate also ships clients for cloud platforms, and not all of them include Managed Agents. Among those cloud platform clients, the Managed Agents methods exist on exactly two: `platforms::aws` and `platforms::google_cloud`.

One property of the resources shapes how the methods get used. An agent is persistent. After `client.beta().agents().create(params)` succeeds, the agent continues to exist, and later work points to it by its ID. An application makes the create call once for an agent and keeps the returned `id`.